Searching for a way to take back an earlier answer, an engineer at a language-tutoring company wants to withdraw the confirmation that his organization handles no health data. He plans to clear it quietly while the lesson-planning tool keeps running on Claude Platform.

That confirmation, made in the Verification Portal, is what Anthropic keeps as the no-PHI record for Enterprise Frontier Safeguards (EFS), which is in beta. PHI stands for protected health information. The engineer can't remove the record himself, because only Anthropic support can do it.

Removal also puts live traffic at risk. It can end the organization's access to EFS and make the organization's API requests fail, which would reach the lesson-planning tool. If the reason for removal is a workload with PHI, the fitting route is to run that workload in an organization that doesn't get EFS and leave the record in place.